**Q: What does the commercial-legal amendment-history skill pull out of each contract document?**

In Step 2, called "Read and index", the amendment-history skill in Anthropic's claude-for-legal repository tells Claude to read each document in chronological order and extract four things from it:

- the document type, such as base agreement, amendment number or addendum
- the execution date
- the parties
- a list of provisions explicitly modified, added or deleted

The parties get an extra check. Claude is told to confirm that they match across all the documents, and to raise a flag if a new party was added or a party's name changed along the way.